Comic artists use a character generator on iPad, and it needs a name and an age for separate fields. So far the developer asks Claude to reply as "name, comma, number" and splits the string by hand.

Structured outputs remove the parsing. With Claude for Foundation Models, the beta Swift package for Apple's Foundation Models framework on the OS 27 betas, a type annotated `@Generable` is requested through `generating:`, and the model returns a value of that type:

```swift
@Generable
struct Sidekick {
  @Guide(description: "Character name") var name: String
  @Guide(description: "Age in years") var age: Int
}

let response = try await session.respond(to: "Invent a sidekick for a space detective.", generating: Sidekick.self)
print(response.content.name)
```

The model's capabilities must include structured output, and all compiled-in constants, such as `.sonnet5`, do. For a model without it, the package throws `LanguageModelError.unsupportedGenerationGuide` instead of silently degrading.